Two POSTs with identical `Mcp-Method` and `Mcp-Name` headers may be an original request and its retry in Model Context Protocol (MCP) Streamable HTTP revision 2026-07-28. Telling them apart requires reading the body, where the presence of `inputResponses` or `requestState` is the sole marker of a retry. A request marked this way is a retry under Multi Round-Trip Requests (MRTR), the pattern through which a server places sampling, elicitation or roots input requests inside its results.